**Q: My teammate wants to hot-patch our system prompt for chats already in progress. That went through on Claude Opus 5.5. Safe on Claude Opus 5.6?**

No. Apply system prompt or tool changes in new conversations instead. Whenever you send a thinking block back, the API verifies that the system prompt, tools, and messages preceding it are unchanged. On Claude Opus 5.6, a Messages API request that fails this check returns a "bound to a different conversation" 400 error by default, even though the same request might succeed on Claude Opus 5.5.

Less obvious changes can fail the check as well. Leaving an empty thinking block out of the history is one, and a change in an MCP server's tool list is another. Review whether your code edits earlier turns before you switch models.